To trade cost against quality in a Claude API request written in C#, combine two settings. One is adaptive thinking, turned on with `Thinking = new ThinkingConfigAdaptive()`. The other is an effort level: low, medium, high or max. The C# SDK names these levels `Effort.Low`, `Effort.Medium`, `Effort.High` and `Effort.Max`, and they are set under `OutputConfig`.

```csharp
OutputConfig = new OutputConfig { Effort = Effort.Max },
Thinking = new ThinkingConfigAdaptive(),
```